"Here's the gap, here's the suggested language" is the output promised in both sweep mode and direct query mode of one skill in Anthropic's claude-for-legal repository. The skill argues that this check is needed because a fast-moving field, multiplying use cases and each newly approved AI impact assessment or triage result leave the written policy behind, so that AI policies drift faster than almost any other policy document. That skill is policy-monitor, part of the ai-governance-legal plugin.